Before recommending an AI tool to clients who own rental homes, a tax adviser in Seville asks where its insurance answers would come from. He does not want clients acting on guesses.

The Claude marketplace listing for the ARAG Spain connector, published as ARAG Spain Insurance Products, addresses that point. According to the listing, the connector combines three things: ARAG-approved product information, guided qualification and access to ARAG pricing services. Guided qualification refers to the questions the connector asks to check initial suitability. The purpose that the listing gives for this combination is that "answers remain grounded in official information."

The adviser can therefore tell clients what the listing claims: product explanations draw on material that ARAG has approved, and prices are requested from ARAG pricing services.